A sales rep at a software firm notices that AI-written meeting notes often read as if they could come from any vendor. She wants advice that reflects what her own employer sells and whom it sells to.

The Common Room plugin, kept in the partner-built folder of Anthropic's knowledge-work-plugins GitHub repository, addresses this with a reference file named my-company-context.md. The file covers gathering three things about the user's company: what it sells, its ideal customer profile (ICP), and its competitive positioning. According to the file, some skills produce better output once they have this understanding. The reason it gives is that the context lets account research, call prep and outreach be tailored to the user's specific product and value proposition.